**I already use `max_tokens: 0` for cache pre-warming. Do the same restrictions carry over to keep-alives on Claude Mythos 5.1?**

Yes. A keep-alive, which re-sends the last request to refresh a prompt cache entry, is bound by the same rejected combinations as pre-warming. On Claude Fable 5.2, Claude Fable 5.1, Claude Mythos 5.2 and Claude Mythos 5.1, three of them can actually come up:

- `stream: true`
- structured outputs (`output_config.format`)
- Message Batches

Forced `tool_choice` and `thinking.type: "enabled"` aren't a practical concern, because those models already return a 400 for them, so a working request never contains them. For streaming, turn `stream` off on the keep-alive. For structured outputs or Batches, use the 1-hour TTL instead of a keep-alive.